One string chooses both the Claude model and the place it runs when an agent is created in the Claude Managed Agents beta on Amazon Bedrock. Take `us.anthropic.claude-sonnet-5-5`, an ID for a US region: its `us.` prefix determines the location, as `eu.` or `global.` would on other IDs. This string is an inference profile ID, and it belongs in the agent's `model` field (`Model` for C# and Go).